Categories can reach Claude as bare names or as names with definitions, and Anthropic's Python content moderation examples show each style. The version with definitions formats every line as a category followed by its meaning:

```python
unsafe_category_str = "\n".join(
    f"{category}: {definition}"
    for category, definition in unsafe_category_definitions.items()
)
```

That code comes from `moderate_message_with_definitions`, which assesses a single message. The names-only style, written as `"\n".join(unsafe_categories)`, appears in the function that checks many messages in one Claude API call, `batch_moderate_messages`.